**Q: I've run a short book for years. What does the idea-generation skill in anthropics/financial-services actually screen on for shorts?**

Its short screen, which looks for stocks to bet against, has seven criteria. On operations, it checks for declining revenue or decelerating growth, margin compression, and receivables or inventory rising relative to sales. Insider selling is on the list, as is a valuation premium to peers without justification. High short interest, meaning a large amount of the stock already sold short, counts when it comes with deteriorating fundamentals. The last criterion is accounting red flags, for which the skill names auditor changes and restatements. The skill also notes separately that short ideas need higher conviction.